Finding where a Ruby method is defined, reading its documentation, completing partly written code, checking a method's signature and seeing problems in a file are five everyday tasks. They correspond to the features called go-to-definition, hover documentation, code completion, signature help and diagnostics. Claude Code gains all five for Ruby projects through a Claude marketplace plugin built on Shopify's open-source implementation, the Ruby LSP plugin.